A golf course's Python agent has Claude move tee times in a desktop booking sheet, using half-size screenshots. The developer needs one function that maps a point to the real screen, and must decide what happens when a point falls outside the picture.

In the computer toolset (beta, Python and TypeScript SDKs), points reach the driver unchanged, so the driver does the mapping and refuses bad points with `ToolError`:

```python
from anthropic.tools import ToolError

SCREENSHOT_SIZE = (1280, 720)
DISPLAY_SIZE = (2560, 1440)


def to_display(coordinate: list[int]) -> tuple[int, int]:
    x, y = coordinate
    width, height = SCREENSHOT_SIZE
    if not (0 <= x < width and 0 <= y < height):
        raise ToolError(f"[{x}, {y}] is outside the {width}x{height} screenshot")
    return x * DISPLAY_SIZE[0] // width, y * DISPLAY_SIZE[1] // height
```

Nudging the point into range would click a spot Claude didn't choose, perhaps another golfer's slot. After a refusal, Claude reads the message and can send a corrected call. Call `to_display()` on every `coordinate` and `start_coordinate` before acting.